"If a model does the grading, won't it wave through anything that looks half right?" asks Hannah, a quality lead at a logistics firm whose team is testing a bot that answers from shipping handbooks.

The Claude Cookbook guide "Retrieval augmented generation" (July 2, 2024) gives her recorded evidence. In its run, Claude 3.5 Sonnet served as judge, comparing each generated answer with a reference answer. It marked partly right answers incorrect when a critical piece of the reference was absent. One answer named only one of two delta types in streamed responses and failed. Another supplied one of two requested dates and failed too. Contradicting the reference was also grounds for a false verdict.

Hannah's team can follow that evaluation pattern, writing reference answers that contain every essential piece so that the judge has each one to check against.